**Reaching the Claude Console through Google Cloud for CMEK**

Some administrators setting up customer-managed encryption keys (CMEK) with Google Cloud KMS enter the Claude Console by opening it from Google Cloud. Their preparation reuses what Claude Platform requires, along with the product-neutral conditions like Anthropic's approval for Access Transparency. One substitution applies: they hold `roles/claude.admin` where Claude Platform asks for Organization Admin. The product in this case is Claude Models on Google Cloud (Anthropic managed).